**`claude mcp add-json` for the `alwaysLoad` key**

`claude mcp add-json` registers an MCP server from a JSON definition and writes it to `.claude.json`. On a Claude Code self-hosted runner (public beta, Team and Enterprise plans), it is the command for setting `alwaysLoad`, the key that makes a session wait at startup for an HTTP or SSE server. The plain `claude mcp add` command offers no `alwaysLoad` flag. Keep `--scope user`, which the runner needs in order to seed the server into sessions. A Dockerfile line looks like this:

```dockerfile
RUN claude mcp add-json core '{"type":"http","url":"https://mcp.example.com/mcp","alwaysLoad":true}' --scope user
```